**Q: I don't really understand why AI gets things wrong sometimes. Will the teacher course on Claude Academy explain what's going on?**

Yes. "AI Fluency for pK–12 educators" has a one-lesson part called "How AI works," where you build a working mental model of what today's AI can and can't do reliably. You explore this hands-on with an interactive next-token simulator, so that you understand why those limits matter for how you use AI in teaching practice. By the end of the course you should be able to recognize the capabilities and limitations of generative AI, including hallucinations and knowledge cutoffs.